**Q: I've written Claude Code skills for a while and I'm switching one to `shell: powershell`. I assume the same commands can exit 1 without killing the skill, since it's all the same feature?**

That assumption is wrong. Claude Code does forgive exit code 1 from certain search and comparison commands when they run as injected commands (the `` !`<command>` `` placeholders that execute before Claude receives the skill). But which commands qualify depends on the shell.

With `shell: powershell` in the frontmatter and the PowerShell tool enabled, the set differs from the one used by the default `bash` shell. It includes `grep` and `git diff`, but not `find` or `diff`. Check any injected `find` or `diff` call in the skill, because a failed injected command aborts the whole invocation and Claude never sees the skill content.